**Q: How does Rakuten judge whether an AI agent is actually valuable to them?**

Rakuten uses two dimensions, according to the description of its Code with Claude session on "AI-nization," its term for the AI effort it is driving across the company. The first is autonomy, meaning how autonomously the agent can run. The second is breadth, meaning how broadly the agent can empower people across Rakuten's business. In the company's own words: "At Rakuten, we evaluate the value of AI agent along two dimensions: how autonomously an agent can run, and how broadly it can empower people across our business." One dimension concerns the agent's independence, and the other concerns its reach among the people who work across the business.